The evaluation harness, which runs test cases against an agent and scores the results, should be built on synthetic data in parallel with work on the rest of the agent stack. That is Anthropic's recommendation in "Don't let infrastructure slow down your agent build" (December 14, 2026). After launch, the article says, the same harness can be reused as a regression test whenever the model, the prompt or a tool changes.